**Why a browser-based MCP testing tool needs a token**

Launching processes on request is a powerful capability to leave behind a network port. In version 2 of the MCP Inspector, the browser app does not hold the Model Context Protocol connections itself. A Node backend owns them and spawns stdio processes on demand. The tool also keeps real credentials. What separates process spawning from other software that can reach the same port is the Inspector backend's API token.